Catching the small number of dismissals likely to turn into lawsuits, while the decision can still change, is the stated aim of one skill in Anthropic's claude-for-legal repository. The skill holds no stored copy of jurisdiction-specific rules or release consideration periods. Those requirements are instead looked up and cited afresh for every review, because the skill says of itself that it "does not state the law." This is termination-review, part of the employment-legal plugin, and its premise is that most terminations are fine.